Making a Claude Code agent the dedicated agent of a Slack channel or workspace is a different event from granting it access to an additional channel. The Claude Compliance API logs the extra-channel grant as `ccr_agent_slack_access_scope_created`, while the dedicated assignment is `ccr_agent_slack_binding_created`. Both come from `GET /v1/compliance/activities`. The binding record gives the agent in `agent_id`, the workspace in `slack_team_id` (like "T01ABC..."), and the channel in `slack_channel_id` (like "C01ABC..."), left empty for a workspace-wide assignment.